# Worked example: the carrots and the surgery

Claude Academy's tutorial "Can you trust what AI tells you?" explains trust in AI through a comparison with a doctor. Working through the comparison step by step shows how it carries over to an AI's answers.

**Step 1: the first recommendation.** Your doctor suggests that you eat more carrots. You wouldn't question this advice.

**Step 2: the second recommendation.** The same doctor recommends surgery. This time you'd probably want a second opinion before going ahead.

**Step 3: compare the two.** The doctor is one person in both cases, yet the checking you do differs. If trust were a switch, it would be on for both recommendations or off for both. It behaves instead like a dial, which is the tutorial's own picture: trust in AI is something you turn, not something you flip.

**Step 4: apply it to an AI.** Suppose you ask an AI a question and the reply arrives well-organized, confident in tone and perhaps backed by citations. The tutorial regards the trustworthiness of such a reply as still undecided. Following the doctor comparison, the useful move is to ask whether the matter at hand is closer to the carrots or closer to the surgery.

**Step 5: choose the setting.** The amount of checking is yours to decide, and the tutorial shows viewers how to set their own level of scrutiny for an AI's answers.